**Our team keeps tasks, notes and calendar events in RingCentral Team Chat, and the developers share code snippets there too. I believe Claude's RingCentral plugin handles those items and not just messages. Is that so?**

That's right. The RingCentral Chat plugin for Claude can create, retrieve and update shared artifacts in RingCentral Team Chat. Its listing names team tasks, notes, calendar events and code snippets among those artifacts, under the heading "Event & Task Management," with the stated aim of keeping team workflows organized. The plugin is in Beta, and the listing notes that its functionality may evolve.